**Q: Is Claude English-only? My mother wants to try it, but menus in English put her off.**

A: No, the Claude interface comes in several languages, both in the web app and in the desktop applications. Besides English, the menus and labels can be shown in French, German, Hindi, Indonesian, Italian, Japanese, Korean, Brazilian Portuguese, and two kinds of Spanish (Latin America and Spain). If your mother's language is on that list, she can switch to it by clicking her profile icon in the lower left corner and opening the "Language" section. If it isn't listed, she can still type to Claude in her own language, because Claude replies in whichever language a person uses.